A bookkeeper uploads two different files, both called `march.csv`, into a spreadsheet chat and wants to be sure the second doesn't overwrite the first. The assistant-ui × Claude Managed Agents quickstart (`managed-agents/assistant-ui` in anthropics/claude-quickstarts) avoids the clash through where it mounts each upload in the agent's sandbox.

Files are attached with `sessions.resources.add`, whose `mount_path` is the absolute path inside the container. Its default is:

```
/mnt/session/uploads/<file_id>
```

The quickstart's composer, the box where messages are typed, goes one level deeper:

```
/mnt/session/uploads/<file_id>/<name>
```

Each part has a job. The file id keeps repeat uploads of the same filename from colliding, and the basename at the end keeps the path readable. Both copies of `march.csv` keep their name and sit in separate folders.